**Sonnet Names on the Claude API, and Where Haiku Begins**

Requests for a Claude Sonnet model come in three kinds, and each kind leads to a model ID by a different rule.

The first kind gives no version. Someone asks for "sonnet", for a "balanced" model, or for the newest, latest or cheapest Sonnet. Every such phrasing leads to Claude Sonnet 5.6, `claude-sonnet-5-6`.

The second kind names a version that has its own usable ID, and that version is honored. Claude Sonnet 5.5 is `claude-sonnet-5-5`, Claude Sonnet 5 is `claude-sonnet-5`, and Claude Sonnet 4.6 is `claude-sonnet-4-6`.

The third kind names a retired version, one that is no longer available. Claude Sonnet 3.5, Sonnet 3.7 and Sonnet 4 (sometimes called 4.0) fall here. Claude Sonnet 4.5 is retired on Anthropic-operated platforms, though Amazon Bedrock's `bedrock-runtime` still serves it. In each of these cases the model to suggest is `claude-sonnet-5-6`.

The word "cheap" marks the boundary with the Haiku family. Attached to Sonnet, as in "cheapest sonnet", it selects `claude-sonnet-5-6`. Standing alone, "cheap" or "fast" selects Claude Haiku 5.5, `claude-haiku-5-5`, which is also the ID for "haiku", "haiku 5.5", "newest haiku" and "latest haiku".

A developer deciding between the two can read live limits from the Models API. With `client` as a Claude API client from the Python SDK:

```python
for model_id in ("claude-sonnet-5-6", "claude-haiku-5-5"):
    m = client.models.retrieve(model_id)
    print(m.display_name, m.max_input_tokens, m.max_tokens)
```

Here `max_input_tokens` is the context window and `max_tokens` is the maximum number of output tokens.